"Should I just paste our Azure subscription ID into Anthropic's Verification Portal?" asks an engineer whose company sells an inventory-forecasting tool to independent bookshops. The shop owners use Claude through the tool, which runs on Claude in Microsoft Foundry.

The answer is no. An Azure subscription is normally one of the things that an organization can add as a linked cloud account, meaning an account it has proved it administers so that Anthropic's programs can apply there. The exception covers organizations whose own customers use Claude through their product on Claude in Microsoft Foundry. Such an organization shouldn't link the subscription itself. Its Anthropic account team links the Foundry organization instead. The engineer's next step is to contact that team, after reading "If you use Microsoft Foundry" in the guide to using user profiles on a cloud platform, which lists what to send.